### Can telemetry destination rights be limited to one workspace?

*I planned to let each team create its own telemetry destination on Claude Platform on AWS by putting the team's workspace ARN in `Resource`. Safe enough?*

That scoping won't work. `CreateAccountTelemetryDestination` (for `POST /v1/organizations/telemetry_destinations`) and `UpdateAccountTelemetryDestination` (for `POST /v1/organizations/telemetry_destinations/{id}`) are account-scoped IAM actions. A workspace ARN has no effect on them, and the statement must use `Resource: "*"`.

Think carefully before granting them that way. A telemetry destination can export telemetry from every workspace in the organization, in every region. Give these two `aws-external-anthropic` actions only to principals you trust with all of that telemetry, not only with their own team's share.